**How many workspaces do I need to split ZDR and non-ZDR customers, and who creates them?**

One per traffic group: a workspace with zero data retention (ZDR) for eligible end customers, and a separate one with 30-day retention for end customers who aren't eligible. An organization admin creates them. This workspace approach applies on the Claude API, Claude Platform on AWS, and Claude Models on Google Cloud (Anthropic managed).

Neither group belongs in the Default Workspace. On the Claude API, the Default Workspace is open to every user whose organization role allows API access. Your company's own usage also stays apart from both groups, in a third workspace, or in a separate organization if you plan to adopt Enterprise Frontier Safeguards.